# Troubleshooting: Claude Science isn't available, or app work can't be added

**Symptom:** You used the standalone Claude Science app, and now you can't use Claude Science in Claude or can't add your projects. Start at claude.ai/science, which shows whether Claude Science is available to you. Your app work stays where it is in every case below.

**Cause: your plan.** A Pro, Max, Ultra, Team, or Enterprise plan is required. The feature is in beta and hasn't reached some Team and Enterprise organizations. If you're on Free and used the app with this account, claude.ai/move-claude-science may let you add some projects, but using Claude Science takes a paid plan.

**Cause: your admin hasn't set it up.** When it's available for your organization, ask your admin to turn it on at claude.ai/admin-settings/claude-science. If claude.ai/science shows **Request access**, selecting it sends that request.

**Cause: your organization is waiting for access.** You may be able to add app work to Claude in the meantime, provided your admin allows it.

**Cause: your organization doesn't allow adding app work.** Nothing is deleted. The work remains on the computer or server where you used the app, but the app can't open it after December 16, 2026 (January 8, 2027 for Enterprise). Ask your admin whether they can allow it. A small number of organizations don't have that option yet because of their data and compliance configuration. Keep your own copies of files and chats, and keep your Claude Science folder (`.claude-science`, or another data location you chose). If permission comes later, you can still add the work, even after app access has ended. Organizations with HIPAA compliance enabled can't add work after March 31, 2027.